**Q: What goes at the back of the report that the initiating-coverage skill builds, and do citations need links?**

Pages 41-50 are appendices, per the Task 5 (Report Assembly) reference in the equity-research plugin of Anthropic's anthropics/financial-services repository. They hold data sources and references, detailed financial model assumptions, and additional supporting tables: extended financial projections, detailed comparable companies data and sensitivity analyses.

References are listed with dates and grouped into five categories: SEC filings (with EDGAR links), earnings calls (with transcript links), company materials, industry reports and news articles. Links are mandatory: "ALL URLs must be clickable hyperlinks".